A question with an answer the user already knows makes errors easy to spot, since the result can be compared with the known conclusion. That is the way to try out a newly tailored briefing skill in Claude Cowork: ask such a question, look over the citations, and have Claude correct any mistakes. The check applies to the Legal plugin's `/brief` skill after Claude has rewritten it for a team.